When a Zoom Contact Center sample disagrees with other material, the sample ranks last. Current official docs take precedence over everything, the current platform API reference comes second, and the latest shipped SDK headers/binaries come third. Samples are still useful as architecture guidance, though not as an unchanging source of truth. This ranking is the operational guidance in the Samples Validation Summary, from the contact-center skill of Claude's partner-built Zoom plugin.